**`labelOverride` in Claude Desktop on third-party (3P)**

`labelOverride` is an optional field of an `inferenceModels` entry, the list behind the model picker in Claude Desktop on third-party (3P). It sets the display name for an ID that the picker can't turn into a readable name, such as a gateway routing alias or an Amazon Bedrock application inference profile ARN. The provider still receives the value of `name`. Here `route-a1` stands for a gateway alias:

```json
{
  "inferenceModels": [
    { "name": "route-a1", "labelOverride": "Default route" }
  ]
}
```